Support for web fetch can't be read from the Claude Models API capability that covers server tools, because only web search and code execution are reported there. Acceptance of one version of a tool is enough to make `server_tools.web_search.supported` or `server_tools.code_execution.supported` true, so some versions may still be unsupported. Accepting either tool makes `server_tools.supported` true. An organization's settings can also break a request that uses a supported tool; an administrator can disable web search, for instance. These flags live under `server_tools` in each model's `capabilities` object.